Three Claude Platform workspaces power a furniture maker's software: one writes assembly instructions, one answers dealer questions, and one is for staging. A junior developer has been asked to "switch on our own encryption key for the whole account" and expects a single toggle.

Two things differ from that picture. A customer-managed key, meaning a key the company holds in AWS KMS, Google Cloud KMS or Azure Key Vault, is attached workspace by workspace in the Claude Console. If all three workspaces should use it, the step is done three times. Attaching also requires the Organization Admin role, so a developer without that role hands the job to someone who has it.

Each attachment is permanent, so the list of workspaces deserves a check first. On Claude Models on Google Cloud (Anthropic managed), the required role is `roles/claude.admin` instead.